An HTTP 200 status with a JSON body containing `"type": "federation_rule"` is what a script sees after it successfully edits a workload identity federation rule through the Claude API. That body is a `BetaFederationRule` object, describing the rule that ties an external OIDC identity to Anthropic. The beta endpoint producing it is Update Federation Rule, `POST /v1/organizations/federation_rules/{federation_rule_id}`. Callers authenticate with an `org:admin` OAuth access token rather than an Admin API key, and an archived rule yields a 400 instead of this object.

```json
{
  "name": "prod-deploy-pipeline",
  "type": "federation_rule"
}
```